**75 seconds to approve an SSH login from Claude Desktop**

Seventy-five seconds is the most time you get to approve a login on your phone when the remote machine itself is waiting for that approval during a Claude Desktop SSH connection. Time spent waiting at a jump host between your computer and the machine is treated differently, since you can allow for it by choosing a longer timeout. For the remote machine's own approval step, the cap holds no matter how large a number you give `ConnectTimeout` in `~/.ssh/config`.